**Reading the meeting ID from inside a Zoom App**

Getting the current meeting's ID takes a call to `zoomSdk.getMeetingContext()`, whose result has a `meetingID` field:

```javascript
const context = await zoomSdk.getMeetingContext();
console.log('Meeting ID:', context.meetingID);
```

Ahead of it comes the setup step, using `zoomSdk` imported from `@zoom/appssdk`:

```javascript
await zoomSdk.config({
  capabilities: ['shareApp', 'getMeetingContext', 'getUserContext'],
  version: '0.16'
});
```

After logging the ID, the example ends with `await zoomSdk.shareApp()`. This sequence of configure, read context and share is the quick start of the In-Meeting Apps guide, part of the Zoom plugin in Anthropic's `knowledge-work-plugins` repository.